No request or response details showing up while you debug Claude API calls from Rust? Check two things, because the beta Anthropic Rust SDK needs both to display its traffic. One is in the code: the program has to add a subscriber, for example by calling `tracing_subscriber::fmt::init()`. The other is in the environment: the program has to run with `RUST_LOG=anthropic=debug`. The subscriber is needed because the SDK writes its logs through the `tracing` crate.